Before approving any spending, the engineering lead at a payroll software company wants to know what the proposed speed tests on their Claude API employee-questions bot involve. The developer's request so far is one line: "try some optimizations."

A measured latency search begins by agreeing a plan, shown in about a screenful. It states the levers (candidate speed changes) that are in, the levers that are out with a reason beside each, the budget for measuring, and the cost limit per task. It also says what will run, in what order, how long it takes, the price as a range, and what the team will have at the end.

Had the lead already named a budget and said not to wait, the plan would count as agreed: it goes at the top of the report and work starts. After approval, the developer returns only if the plan outgrows what was approved.